# Worked Example: Startup Checks for a Zoom App with Sign-In and Layers

Consider a Zoom App with two optional controls: an auth button for In-Client OAuth and a button for the Layers API, which lets an app take over video rendering in the Zoom client. The approach below follows the running-contexts guide of the zoom-apps-sdk skill, in the partner-built Zoom plugin for Claude (anthropics/knowledge-work-plugins).

First, the app configures the SDK and keeps the response:

```javascript
import zoomSdk from '@zoom/appssdk';

const configResponse = await zoomSdk.config({
  capabilities: ['getMeetingContext', 'getUserContext', 'runRenderingContext'],
  version: '0.16'
});

console.log(configResponse.unsupportedApis);
```

The guide advises inspecting `unsupportedApis` after `config()`. That property reports capabilities the app asked for that the current Zoom client version does not make available.

Next, the app asks which APIs are supported and builds its interface from the answer:

```javascript
const { supportedApis } = await zoomSdk.getSupportedJsApis();

if (supportedApis.includes('authorize')) {
  showAuthButton();
}

if (supportedApis.includes('runRenderingContext')) {
  showLayersButton();
}
```

Each string serves as a signal. According to the guide, `'authorize'` in the list means In-Client OAuth is available, and `'runRenderingContext'` means the Layers API is available.

Suppose the list contains `'authorize'` but not `'runRenderingContext'`. The first condition is true, so `showAuthButton()` runs. The second is false, so `showLayersButton()` is never called and the user sees no Layers control. With the list reversed, only the Layers button appears, and when both names are present the app shows both buttons.